**Recent errors** is one of six places to look when a denied file gets through the beta file checks of Inference hooks (Claude Enterprise); the others are your rules, **Enforce verdicts**, **Mode**, **Requests inspected (%)**, and **Who is inspected**. The test that reveals such a miss runs about a minute after you start enforcing: upload, in a claude.ai chat, one file your rules deny, watch it be refused, and find the deny in your AI security server's records. Avoid plain text and code files, which might get no file check.